A telemetry destination in the Claude API (the beta `BetaTelemetryDestination` object) is an OpenTelemetry export target that belongs to an organization. Each destination covers certain workspaces. The routing rule is that a workspace's spans are sent to every destination that is enabled and covers that workspace, so a workspace covered by two enabled destinations has its spans delivered to both.